Subagent priority in Claude Code decides which definition is used when several subagents share the same name. The definition from the higher-priority location wins, in this order:

1. Managed settings, which are organization-wide (highest)
2. The `--agents` CLI flag, for the current session
3. `.claude/agents/`, for the current project
4. `~/.claude/agents/`, for all your projects
5. A plugin's `agents/` directory, wherever the plugin is enabled (lowest)